**Does the workspace binding on an `org:admin` token restrict what it can manage?**

*My OAuth token is bound to our staging workspace. It handles other workspaces fine, but organization webhooks fail.*

That matches how Anthropic's Admin API treats these tokens. On its endpoints, an `org:admin` OAuth token isn't confined to the workspace it's bound to, which is why your other calls succeed. Organization webhooks are the exception: a token bound to any workspace other than the Default Workspace can't use `/v1/organizations/webhooks`.

Three credentials work for those endpoints: an Admin API key (`sk-ant-admin...`), an `org:admin` token bound to the Default Workspace, or an `org:admin` token bound to no workspace at all.